The model list for mid-conversation system messages on Claude Platform on AWS spans four families. These messages are system instructions introduced after a conversation has started, through the Messages API or Managed Agents. The supported models are:

- Claude Fable 5.2, Claude Fable 5.1 and Claude Fable 5
- Claude Opus 5.6, Claude Opus 5.5, Claude Opus 5 and Claude Opus 4.8
- Claude Sonnet 5.6 and Claude Sonnet 5.5
- Claude Haiku 5.5

The Claude Mythos family has no entry for this platform.